**Q: I've taught U.S. history for years and I'm picky about prep notes. How much ground does one lesson from `k12-lesson-plan-creation` cover, and what does it tell the teacher up front?**

One social studies lesson from Anthropic's `k12-lesson-plan-creation` skill investigates a single supporting question, one of the 3–5 that would make up the full unit under the unit-level compelling question. "Lesson goals & background for the teacher" then lists 1–2 SWBATs ("students will be able to" objectives) and specific assumed prior knowledge. It gives 2–3 anticipated challenges for the topic and sources, each laid out as what students do, why it happens and the teacher move. It also has 4–6 key vocabulary terms, defined at grade level and each introduced at the moment the lesson needs it. The background content itself sits in the lesson sequence.